Lead Management Assistant, Knowledge Base Quality Assistant, Customer Support Assistant, Customer Service Order Triage and Advanced Pricing Price Rule Review all belong to the Customers & Sales area of the NetSuite SuiteSkills plugin, which is offered in the Claude marketplace. The plugin's listing groups them, among other items, under a single skill, and that skill's name is `netsuite-suiteskills-customers-sales`.